A mountain observatory's Linux host has no access to `api.anthropic.com`, yet Claude Enterprise should reach its observing-schedule MCP server. The MCP tunnel option for this is "Your own CA": you create the certificate authority (CA), and its key sits in the deployment.

Make a CA for this tunnel only, in a new, empty directory, with OpenSSL 3:

```bash
(umask 077; openssl req -x509 -newkey ec -pkeyopt ec_paramgen_curve:secp384r1 \
  -pkeyopt ec_param_enc:named_curve -nodes -sha384 -days 1825 -keyout ca.key -out ca.crt \
  -config <(printf '%s\n' '[req]' prompt=no distinguished_name=dn x509_extensions=ca \
    '[dn]' 'CN=MCP Tunnel CA' '[ca]' basicConstraints=critical,CA:TRUE,pathlen:0 \
    keyUsage=critical,keyCertSign,cRLSign subjectKeyIdentifier=hash))
```

The command writes `ca.key` and `ca.crt`. Don't substitute the observatory's company CA. Anyone who can read `data/` on Docker Compose, or the namespace's Secrets on Kubernetes, can read the CA key.